**Worked example: organizing a team launch with RingCentral Chat in Claude**

Consider a project coordinator who has added the RingCentral Chat plugin, a Beta integration from the Claude marketplace that connects Claude to RingCentral Team Chat. She has a launch to organize, and each step below uses a feature that the plugin's listing describes.

1. **Find the team.** She asks Claude to search for teams relevant to the launch and then to join one. Searching for teams, joining or leaving them and managing their members are all supported, subject to the user's permissions.
2. **Write to colleagues.** Claude drafts an update for the team, and she has it sent. Later she replies to a coworker in a direct conversation. Drafting, sending and replying work from Claude in both teams and direct conversations.
3. **Record the work.** Next she has Claude create a team task and a calendar event for the launch review, retrieve an existing note, and update it. Tasks, notes, calendar events and code snippets are among the shared artifacts that the plugin can create, retrieve and update to keep team workflows organized.
4. **Present a summary.** For the final announcement she wants more structure than an ordinary message offers, so she asks Claude to send an Adaptive Card. Adaptive Cards give team chats a rich, interactive and structured presentation of a message.